**Catching type problems in a plugin's hooks module**

A Claude Code plugin author with a hooks module written in TypeScript can have it type-checked, starting with version 2.1.323. Findings come back as warnings, and adding `--strict` turns them into a failure. Mod authors got something in the same release: a view of which `$` nouns their `engine.create` hook adds, withholds or replaces. Both come from the same command, `claude plugin validate`.